# Five misconceptions about Claude Managed Agents, corrected

Claude Managed Agents is a beta feature of Claude Platform. An *agent* is a persisted configuration, and a *session* is one run that references it. The beliefs below sound plausible, and all five are wrong.

**"The whole agent lives inside the container."** Execution is split between two places. Anthropic's orchestration layer runs the agent loop, while each session gets its own provisioned container to use as a workspace.

**"So the container is only scratch storage."** It does more than hold things. The agent's tools execute there: bash commands, file operations and code all run in the session's container. The loop is the part that stays outside it.

**"Passing the agent ID gives me the same configuration every time."** A bare string in `POST /v1/sessions`, such as `agent: "agent_abc123"`, resolves to the agent's latest version. If the agent was updated yesterday, today's session gets the update. Selecting one particular version requires the object form, `{type: "agent", id, version}`.

**"Creating a new agent for each run is harmless and keeps runs independent."** Code that calls `agents.create()` on every invocation accumulates orphaned agents and pays the create latency each time with nothing in return. It also defeats versioning, which depends on one agent being created once and reused across runs.

**"Anything about a session can be adjusted while it runs."** The `sessions.update()` call can change `tools` and `mcp_servers` on a running session, but `vault_ids` is different. It attaches only at session creation, so it has to be supplied when `sessions.create()` is called.